**Can our product manager iterate on prompts without me setting up her laptop?**

*She keeps sending me wording tweaks to run through my Python script, and it's eating my afternoons.*

Point her to the Claude Console at platform.claude.com. The Console is where you craft and test prompts for Claude directly in a web browser, so she can write a prompt, try it, and revise it there herself. When a version works, you can carry that wording into your script. Note that the Console is a different destination from claude.ai, which is for people who want to chat with Claude. For ideas on what to change between attempts, she can read Anthropic's Prompting best practices guide, which has general and model-specific advice.